**Brief for a contract designer: the "Link your Claude organization" button**

Hi Mateo,

Before you open a design file, here is the background on the button we need for our meeting-notes app's account page.

We are adopting Linked billing, part of Claude Platform OAuth on the Claude API. It lets our app link a customer's Claude organization and then bill requests to it, so that organization pays for the usage at its own rates. Claude Platform OAuth is a Beta Service: endpoints, parameters and behavior can change during the beta, and it might not be suitable for production use.

You don't need to invent the button's look. Anthropic's OAuth apps documentation specifies its colors and its logo, and it also gives the HTML and CSS, which Dana on the front end can build from. Please spend your hours on placement and on the copy around the button.

That copy could tell customers three things:

- They approve our app on `auth.claude.com`, not in our product. The page uses whichever Claude account is signed in to the browser and offers only that account's organizations.
- The person approving needs the Admin or Billing role in the organization being linked.
- They will be asked for a monthly spend limit for our app in whole US dollars, and they can continue without one.

Skip any mockup showing how much of that cap is used, because our app can't see the cap or the usage against it.

On timing, the back-end team is following Anthropic's guide "Link and bill a customer", which begins with a test customer. Your layout will first be tried in that test run.

Thanks,
Noor